**What Omit resource parameter requires**

**Omit resource parameter**, the setting that makes Claude Desktop send no OAuth `resource` parameter for a managed MCP server, needs all of the following when it is **On**:

* **Client ID**
* **Scope** with at least one scope besides `openid`, `profile`, `email`, `address`, `phone` and `offline_access`
* **Tenant ID**, or a single **Authorization server** entry, or **Authorization URL** and **Token URL** with **Authorization server** empty

Claude Desktop doesn't load an entry that misses any of these. The server is then absent from the app, and `main.log` records `managedMcpServers entry "<name>" dropped` along with the reason.